**Claude mentions a redirect and goes no further**

If Claude Code tells you a page redirected and gives you nothing from the page itself, ask it to fetch the address it was redirected to. This happens when the destination is on a different host, where the difference goes beyond gaining or losing a `www.` prefix. In that situation the result holds only the new URL, with none of the page's content, and the tool producing that result is WebFetch.